Refusal fallbacks, controlled by the server-side `fallbacks` parameter (beta) of the Claude API, are opt-in. Leave the parameter out of a `claude-fable-5-2` (Claude Fable 5.2) request and a refusal simply stops that request. Include it, and a policy decline causes the API to re-run the same request on the fallback model inside the same call. Code written for `claude-fable-5-2` should include the parameter by default where it is supported; the Batches API rejects it, it is unavailable on Amazon Bedrock, Vertex AI and Microsoft Foundry, and it is not listed for Claude Platform on AWS.